Uploading each floor plan once and then referring to it by ID worked well for an interior-design app on the Claude API. Mood-board images were simpler still, because the app passed Claude a web address. Now the developer is pointing the same code at Amazon Bedrock's `bedrock-runtime` endpoint.

Both habits have to change. The upload-and-reference approach is the Files API, and the web-address approach is a URL source. Neither input method is supported on `bedrock-runtime`, and the URL restriction applies to images and to documents alike.

The restriction concerns how content reaches Claude. PDF support is available on Bedrock through both the Converse API and the InvokeModel API, so PDF floor plans remain usable. The developer needs to rewrite every code path that passes a file reference or a link.